**Defaults for `injection_location` on create?**

*Claude Managed Agents API, creating an environment-variable vault credential. What do I get if I leave it out, or send half of it?*

The two cases give different results. `injection_location` chooses whether the secret replaces the sandbox's placeholder in request headers, request bodies, or both.

Leave the field out entirely on an API create, and both header and body substitution are enabled. Provide the object, and any field missing from it defaults to `false`. This fragment therefore creates a header-only credential:

```json
"injection_location": { "header": true }
```

Sending `{"body": true}` on create would likewise leave `header` false. These rules cover creating an `environment_variable` credential through the API. Credentials created in the Console start header-only, and updates merge fields individually.